**A hand-rolled tool-result clearing function**

`demo_clear_tool_results` is a minimal Python version of tool-result clearing for Claude API message lists. It finds `tool_result` blocks and overwrites all but the last `keep` with a placeholder.

```python
def demo_clear_tool_results(messages: list[dict], keep: int = 3) -> int:
    positions: list[tuple[int, int]] = []
    for mi, msg in enumerate(messages):
        if msg.get("role") != "user" or not isinstance(msg.get("content"), list):
            continue
        for bi, block in enumerate(msg["content"]):
            if isinstance(block, dict) and block.get("type") == "tool_result":
                positions.append((mi, bi))
    to_clear = positions[:-keep] if keep > 0 else positions
    for mi, bi in to_clear:
        messages[mi]["content"][bi]["content"] = "[cleared to save context]"
    return len(to_clear)
```

It lacks token counting, automatic triggering, correct `tool_use`/`tool_result` pairing invariants, tool-specific exclusions, and model-side awareness that clearing happened.